Resumable Messages is in beta on the Claude API, and enabling it on a request changes the handling of `pause_turn`, the stop reason returned when the server-side tool loop pauses on a long-running turn. The paused response is continued with its resumption token. If the continuation request enables Resumable Messages yet carries no token, it can return a 400 error.